**Q: The agent decides on its own what to install during a task, and nothing is predeclared. Which network setting should I touch?**

Touch `allowed_hosts`. In a Claude Managed Agents (beta) cloud environment with `limited` networking, an agent that installs packages while it runs should have only the registry hosts it needs added to that list. Keep `allow_package_managers` at `false`.

The reason is scope. Turning on `allow_package_managers` opens all the package manager hosts, including everything on `github.com`, `gitlab.com`, and `bitbucket.org`, where sandbox code can upload files. That option is required only when the environment's `packages` setting lists packages. A listed registry host still accepts uploads such as package publishing, since access is granted by host.